**Q: Why does setting up Microsoft sign-in for the Claude Office add-in start with restricting sideloading? What do I actually change?**

Microsoft sign-in for Claude for Microsoft 365 needs the redirect URI `brk-multihub://pivot.claude.ai` on your Entra app, and a sideloaded manifest can request tokens from an app that has it. That is why the restriction comes before you add the URI.

- **Excel, PowerPoint, and Word**: once the add-in is deployed, turn off Office Store access. Then confirm that members still see the add-in.
- **Outlook**: remove the My Custom Apps role.

These settings limit sideloading, but they may not block every way of doing it.